**Missing admin consent for Microsoft Graph permissions in Claude Desktop**

The local Microsoft 365 connector calls Microsoft Graph directly from each user's device, so its dedicated Entra app registration holds Graph delegated permissions of its own. Those permissions need admin consent. If consent was never granted, a user signing in from Claude Desktop on 3P is stopped with the message that admin consent is required, under the error code `AADSTS65001`.